`inferenceGeo` (Java and PHP) and `InferenceGeo` (C# and Go) are language-specific spellings of the Claude API parameter `inference_geo`. The value it carries never selects a separate rate limit allowance. A request marked `inference_geo: "us"` and another marked `inference_geo: "global"` both use up capacity from a single pool, since the Claude API shares its rate limits across every value of the parameter.